**We keep Auto mode off and use Manual mode through our gateway, so I figured nothing checks shell commands but us. Why did one get flagged and not run?**

Manual mode changed. For third-party (3P) deployments, Claude Desktop v19.28495.1 (2026-12-15) altered Manual mode in the Claude tab on a gateway or an Anthropic API key: your provider can check shell commands even with Auto mode off, and flagged commands don't run. Requests include details such as folder paths and a user name.

A setting named `inferenceGatewayAutoModeServerChecks` exists, but a flagged command isn't the reason to touch it. Turn it off only if messages fail on a gateway, and restart afterward.